Overnight, a plant-care reminder app renews sessions for people who logged in with a Claude account. A few renewals fail with `invalid_grant`, and the job's retry loop resends them again and again.

Retrying is the wrong response to this error. For signing in with Claude, which is in beta, `invalid_grant` on a refresh means that the refresh token has expired or is no longer valid, and the app must sign the person in again.

A token can become invalid in ordinary use. Each refresh replaces the `refresh_token`, and the old one stops working with no grace period. Retrying with the same `refresh_token` is right after no response, a 429, or a 5xx, but if the earlier request had completed, the retry gets `invalid_grant`. At that point the app should stop the loop and send the person through sign-in.